**Designing a table to track the Claude Enterprise invitations we send from Python. Which fields come back on creation, and are any of them null?**

Create the invite with the Python SDK's Admin API method:

```python
client = anthropic.Anthropic()

invite = client.organization.invites.create(
    email="newhire@example.com",
    role="managed",
    rbac_group_ids=["rbac_group_01UvWxYzAbCdEfGhIjKlMn"],
)
```

The object you receive has `type` set to `"invite"`, an `id` that starts with `invite_`, and then `email`, `role`, `invited_at`, `expires_at`, `accepted_at`, `status` and `rbac_group_ids`. Make the `accepted_at` column nullable, because it is null on a freshly created invite, whose `status` is `pending`. Timestamps look like `2026-07-06T16:20:11Z`. This particular call needs a key with `write:members` and `write:rbac_groups`, given the `managed` role and the group list.